**If I change an unused S3 bucket's key between activating and attaching, will it matter?**

*Chatty version: we activated our Amazon S3 bucket for Enterprise Frontier Safeguards (beta) customer-owned storage, but no workspace uses it yet. It seems like a quiet moment to change the default encryption key before we attach through the Claude Admin API.*

It will matter. When no workspace uses the bucket yet, Anthropic checks it again at the attach, and it refuses the attach if the default encryption key changed after activation. Moving to another key is possible with IAM roles you created with your own tooling, through a procedure that includes registering and activating the bucket again. Anthropic's CloudFormation template and Terraform file set the roles up for one key and have no supported way to use another.